Incremental goals and self-correction are two prompt-writing practices in the README of the Ralph Loop plugin for Claude Code. Incremental goals means splitting a large task into phases, each with tests. In place of "Create a complete e-commerce platform.", the README shows:

```markdown
Phase 1: User authentication (JWT, tests)
Phase 2: Product catalog (list/search, tests)
Phase 3: Shopping cart (add/remove, tests)

Output <promise>COMPLETE</promise> when all phases done.
```

Self-correction means a test-driven development (TDD) prompt: write failing tests, implement the feature, run the tests, debug and fix failures, refactor if needed, repeat until all are green, and then output the completion promise, the phrase that signals completion.